**Q: My web app already has a `pg` connection pool. Is it fine to reuse it for the Postgres session store from the Claude Agent SDK examples? And does the table clean itself up?**

Avoid sharing it if your request handlers hold connections. For the reference Postgres `SessionStore` adapter in the TypeScript SDK, which stores session transcripts in a table, size the `pg.Pool` for the number of concurrent sessions you expect, and keep it apart from request-handler code that holds on to connections.

The table does not clean itself up and grows without bound. Add a retention job that removes old rows, along the lines of `DELETE WHERE created_at < ...` with a cutoff you choose. The adapter is reference code, so both items belong on your list before production.